# Decision guide: entering a meeting with the Zoom Meeting SDK in React Native

This guide follows the lifecycle recommended by the Zoom plugin, a partner-built Claude plugin for Zoom integrations found in the anthropics/knowledge-work-plugins GitHub repository. Three questions decide what a React Native app should do next.

**Did initialization or authentication fail?**
Initialization is the job of `initSDK`, a call that runs once and receives `jwtToken`, `domain` and logging options. Should initialization or authentication fail, the plugin's instruction is: "stop and rotate token before retrying." The order is to stop first, rotate the token second, and retry only after that.

**Has the app checked `isInitialized()`?**
The plugin puts this check between `initSDK` and the user's choice of how to enter a meeting. An app that is about to perform a meeting action should check `isInitialized()` before doing so.

**Is the user a participant or the host?**

| Role | Call | Listed with the call |
|---|---|---|
| Participant | `joinMeeting` | No ZAK is listed |
| Host | `startMeeting` | A ZAK |

A user who takes part as a participant goes through `joinMeeting`. A user acting as host goes through `startMeeting`, with the ZAK that the plugin attaches to that path. Both branches lead to the same following step, in which the native Meeting SDK UI/session runs.